Some organizations have developers who sign in to the same LLM gateway from Claude Code in the terminal as well as from Claude Desktop. If such an organization also manages its Claude Desktop gateway configuration from the Enterprise Admin Console, one registered redirect address is not enough for gateway single sign-on. The application registered in the identity provider, such as Microsoft Entra ID, then needs a second redirect URI.